**Filling in a feature comparison table: what goes in the data handling columns for MCP tunnels?** *I have one row per Claude Platform feature, with columns for ZDR, HIPAA and endpoint.*

Write "Not eligible" in both status columns and `/v1/tunnels` in the endpoint column:

| Feature | Zero data retention | HIPAA | Endpoint |
| --- | --- | --- | --- |
| MCP tunnels on Claude Platform | Not eligible | Not eligible | `/v1/tunnels` |

An MCP tunnel connects a Claude Platform workspace to private Model Context Protocol (MCP) servers in your network. Zero data retention (ZDR) and HIPAA are the two data handling programs listed for the feature, and it falls outside both. A note that the feature is in research preview would also suit your row.